Dollar thresholds in an escalation matrix cannot be applied to a contract whose price is unknown, and an MSA (master services agreement) may not state one. The instruction to Claude in that case is to "stop and ask" for the ACV, the annual contract value, before doing escalation math. It appears in the Orient step of vendor-agreement-review, the commercial-legal plugin skill in anthropics/claude-for-legal, which calls the split of terms in the MSA and price in the Order Form typical.